Two consecutive log reads on a restaurant's kitchen-order display give different answers: the first shows a few requests, the second shows nothing. The display had been running since lunch prep, well before the troubleshooting agent on `claude-opus-5-5` connected, and the developer suspects a bug.

Both results fit how `read_console` and `read_network` work. These optional members of the browser use tool (`browser_toolset_20260801`), disabled by default and enabled through `configs`, return a tab's console entries and network requests. Each call covers only what has accumulated since the previous read of that tab, so a second read right after the first can be empty.

History also has a starting point: entries exist only from the moment the browser automation attached to the tab. Lunch-prep activity is outside that window. An empty result on an already-open tab is no evidence that the tab had no traffic.